# How to backfill the Compliance API Activity Feed and catch late session deletions

A backfill pages through older entries of the Compliance API Activity Feed, which returns activities newest first. The position is tracked with a cursor, an opaque string taken from each response's `last_id`.

```text
cursor = stored_cursor
loop:
  if cursor is not null:
    page = GET /v1/compliance/activities?after_id={cursor}&limit=100
  else:
    page = GET /v1/compliance/activities?limit=100
  store(page.data)
  if page.last_id is not null:
    cursor = page.last_id
  if not page.has_more: break
persist(cursor)
```

1. Load the stored cursor. When there is none, leave `after_id` out of the request.
2. Store `page.data` before moving the cursor, and replace the cursor only when `last_id` is not null.
3. Leave the loop once `has_more` is false, then persist the cursor.

Inside `store`, key each record on `id`, the activity's unique string identifier. Every activity also brings `created_at` (RFC 3339), `organization_id`, `organization_uuid`, `actor` and `type`, plus type-specific extras such as `claude_file_id` on file events. Let unfamiliar `type` and `actor.type` values through instead of rejecting them, and ignore fields you did not plan for, so that a newly shipped activity type does not break the job.

One activity type needs a second pass. `ccr_session_deleted` records that a session in the cloud was deleted, and it can reach the feed hours or days after the Compliance API or your retention policy removes the session's chat. Its `created_at` is the deletion time, so it lands in a period that you may already have read. Query older time windows again, using `created_at.gte` and `created_at.lt`, and deduplicate on `id`. No amount of re-querying finds one for a session deleted because a user deleted a scheduled task, since those sessions get no such activity.